**I logged in with `ant auth login`, but my C# app ignores the profile. I assign `ApiKey` from an environment variable that isn't set locally, so it's null. Shouldn't the client fall back to my login?**

It won't. In the Anthropic C# SDK, setting `ApiKey` on `AnthropicClient` at all, even to null, stops the client from reading an `ant auth login` profile. The assignment itself is what turns the profile lookup off.

To use your profile for Claude API calls, leave the property untouched:

```csharp
using Anthropic;

AnthropicClient client = new();
```

Where you do need an explicit key, throw when the variable is missing, so that a null never gets assigned unnoticed.